**Our system prompt and agent harness were tuned over a year on older Claude models. Is any of that tuning actually harmful on Claude Fable 5.2, or just unnecessary?**

It can be either. Anthropic tested instructions and harness interventions built for earlier models on Claude Fable 5.2 and saw three outcomes among some of them: higher cost, side effects, or no effect at all. Treat the migration as a reason to audit both the prompts and the harness, meaning the code that runs the agent loop. Good places to look are standing instructions to delegate, token budgets displayed to the model, code that edits earlier turns, lines asking the model to think less, strict writing rules, and cautions that have built up in memory and notes.